**Why tokens signed with a new key get `401` from a C# MCP server**

For up to five minutes, a C# Model Context Protocol (MCP) server on default settings can refuse tokens signed with a key it hasn't seen. ASP.NET Core's JWT (JSON Web Token) bearer authentication re-downloads signing keys on a 12-hour cycle and on seeing an unknown key, answering `401` until the fetch completes, but by default it does so no more than once per five minutes. The `AddJwtBearer` option that reduces the wait is `RefreshInterval`:

```csharp
options.RefreshInterval = TimeSpan.FromSeconds(30);
```